**Questions about showing Claude's messages while async tool calls run**

*Why can't my Claude API application just display `text` blocks?*

While async tool calls (calls that keep working after a `running` result) are in progress, Claude may report on one and then call `wait` to pause for another. On some models, words written ahead of any tool call, `wait` included, can arrive in a `thinking` block. Under the default `thinking.display` for those models the block is empty, and the report is hidden.

*What should I add if users have to see those reports?*

Provide a tool that sends the user a message, known as a send-to-user tool. The system prompt should direct Claude to use it for such reports and to reply in plain text when nothing is running.

*Can I add the tool once the first async call starts?*

Declare it earlier. Like the wait tool, it goes in `tools` on the first request.

*Does the tool guarantee delivery?*

No. It improves the likelihood, as does answering a wait call with the recommended `A result arrived.` Claude can nonetheless write text and go on to call `wait`.

*Does the model make a difference?*

It does. The recommended wait answer is less helpful on Claude Fable 5 than on the other models. For Claude Opus 5.5 and Claude Sonnet 5.5, the prompting guide for each model has guidance titled User-facing progress updates.

*Is Claude's report the same thing as a progress update that I send?*

They run in opposite directions. Claude's note is meant for the user. The update an application sends is a `tool_result` with `"status": "running"`, carrying new output to Claude.